When a self-hosted Claude Managed Agents server can't send risk detection emails, half-configured SMTP credentials are one cause to check. A sign-in name with no password has that effect, and so does a password with no sign-in name. In some cases the server won't start either. Two states are valid: both values set, or both unset for an SMTP server that needs no sign-in. The settings to compare are `mail.username` and `mail.password`.